**Telling Okta's token from Anthropic's token**

Two responses in an Okta federation flow contain a field called `access_token`, and they hold different things. Okta's token endpoint returns a JWT that serves as the identity token. Anthropic's Workload Identity Federation exchange then returns the short-lived credential for the Claude API. The second one can be identified by what accompanies a successful exchange: an `expires_in` value counted in seconds, and an `access_token` whose first characters are `sk-ant-oat01-`.